Before recommending training to her lab, a principal investigator in plant genetics wants to know what her students will have in hand afterward, beyond notes. In the Claude Academy course AI Fluency for Scientists (beta), learners build three things. The first is a workspace where Claude already knows their research, so they stop explaining it again. The second is an agent, meaning an AI that works toward a goal on its own, which finds the new papers in their field and reports to them every week. The third is a benchmark of five tasks that shows whether a new model is better at their own work. The course is meant for bench, computational or clinical life scientists, requires no AI experience and takes about 3 hours.